**Q: Linked billing app review finished. What changes on approval vs. rejection?**

If Anthropic approves it, the app is live and any eligible customer can link. The OAuth apps page in the Claude Console lists it as **Active**, and the **Who can link** setting reads **Any Claude user**. The **Test users** list is hidden, but the connections your test users made remain in place.

With a **Not approved** result, you can't publish the app again on your own. Your test users do still keep their connections, and you can keep editing the list. Linked billing belongs to Claude Platform OAuth, a beta service, so this behavior can change during the beta.